**Q: How do I get Claude Code talking to our other tools? I'm tired of copying Sentry logs and Slack messages into the prompt by hand.**

Add MCP servers. MCP is an open standard, and an MCP server connects Claude Code to a tool that you already use, so that Claude can search Slack, run BigQuery, grab Sentry logs and more.

There are two ways to add a server. One is the CLI command:

```
claude mcp add
```

The other is the `"mcpServers"` block in `settings.json`. Once the Slack MCP is enabled, for example, you can paste a bug thread into Claude Code and just say "fix".